The cached list of skills from a connector is kept under Anthropic's key, even in a Claude Enterprise organization with customer-managed encryption keys (CMEK). Anthropic caches it if an owner turns on skills from connectors. The list holds each skill's frontmatter, such as name and description, along with the paths, sizes and hashes of its files. A user's saved **Always allow** approval, which records the connector's ID and the skill's name and version, sits under Anthropic's key as well.